**I assume MailProbe checks an address by firing off a test message to it. Won't the people on my list notice that?**

That assumption is mistaken, going by MailProbe's listing in the Claude marketplace. MailProbe is a plugin that verifies email addresses in real time from your assistant, and its listing states plainly: "Nothing is sent to the address." On that claim, the address being checked gets no test message from the verification. The same listing makes a second statement about how the service runs, which is that MailProbe is "Hosted in the EU." Both points are the listing's own claims about the plugin.